Claude Sonnet 5, a legacy Sonnet model, is offered on seven platforms:

- Claude API
- Amazon Bedrock
- Amazon Bedrock (bedrock-runtime)
- Claude Models on Google Cloud (Google managed)
- Claude Models on Google Cloud (Anthropic managed)
- Microsoft Foundry
- Claude Platform on AWS

Amazon Bedrock and Google Cloud each appear twice, because each has two separately listed variants.